A Claude Tag Bundle can store credentials for outside services, and Claude relies on them to work with those services from Slack. A company's billing API is a typical example of such a service. The Claude Tag API, which is in beta and limited to Claude Enterprise organizations, gives your own systems two jobs here: adding credentials to a Bundle and rotating their secrets.